**What an organization invite must specify in the Claude API**

Two pieces of information are mandatory when inviting someone to an organization: who the person is and what role they will hold. On the Create Invite endpoint (`POST /v1/organizations/invites`), the first is `email`, an email-formatted string, and the second is `role`. Five role strings exist for the request: `user`, `managed`, `developer`, `claude_code_user` and `billing`. The type of organization determines which of them it takes. Assigning the invitee to RBAC groups is a third, optional choice, made through the `rbac_group_ids` parameter.